**Knowing how many recommendations Claude Code will act on**

Before pressing `f` in Claude Code's `/usage` screen, you can tell whether all of the suggested changes or only some will be acted on. Partial coverage is written as two numbers, rows acted on and then rows shown, as in `f to fix 2 of 3`. Full coverage drops the `of`, as in `f to fix both`. This text is the footer hint for the fix shortcut (v2.1.305 or later), which applies to the recommendations that Pro, Max, Ultra, Team, and Enterprise subscribers see.